# Incident review: a release went into another team's plugin

**Setting.** A Claude Enterprise organization publishes plugins from two pipelines. Each calls the Plugins API with its own Enterprise Admin API key.

**What happened.** The support team's pipeline tried to create a plugin and received `409` with `error_code` set to `plugin_name_taken`. Its fallback read `details.plugin_id` and uploaded a version to that plugin. The plugin belonged to the sales team, which had chosen the same name earlier.

**How it was traced.** Writes through the Plugins API land on the organization's Compliance API Activity Feed, attributed to the calling key as an `api_actor` that carries its `apikey_` ID. (A write that alters no field or setting leaves no entry.) Reviewers compared three event types:

- `claude_plugin_created`, emitted for a plugin created by an upload or an accepted request to publish, carried the sales key.
- `claude_plugin_version_created`, emitted when a version is stored, carried the support key for the newest version.
- `claude_plugin_updated`, emitted when a new version is uploaded to an existing plugin, also carried the support key.

The resources agreed with the feed, because `created_by` on a plugin or version shows the same actor as the key that created it. A Git synchronization was ruled out: the feed attributes versions it stores to a `system_actor`, and a plugin it creates emits only `claude_plugin_version_created`.

**Fix.** On `plugin_name_taken`, the pipeline now calls `GET /v1/organizations/plugins/{plugin_id}` and inspects `created_by`, which is `null` when no creator is recorded. It uploads versions only when the holder is the plugin it meant to update. If the holder is a different plugin, or the error has no `plugin_id`, the team picks another name.